**New organizations in EFS setup**

Enterprise Frontier Safeguards (EFS, beta) setup on Claude Platform lets an approved company decide which organizations to link and whether to create a new one. Picking a new organization doesn't by itself guarantee that it gets made: the Verification Portal usually creates it as the company accepts the EFS terms. Leaving through **Finish without terms** or **Cancel** keeps the use marked for organizations, but it doesn't create the new one.